The Financial Close template in the sox-testing skill, from the finance plugin in Anthropic's knowledge-work-plugins repository, gives Claude five pre-built steps for SOX testing of period-end close and reporting controls. These are to verify account reconciliation completeness and timeliness, test journal entry approval and segregation of duties, verify management review of financial statements, test consolidation and elimination entries, and verify disclosure checklist completion. Because the skill does not provide audit or legal advice, its workpapers should be reviewed by qualified financial professionals before use in audit documentation.